**Why a Claude response about a PDF can arrive in several parts**

A response from Claude on Amazon Bedrock may come back split into several parts rather than as plain text alone. Some of those parts hold the familiar written answer and are called text parts. Others hold structured data linking statements to the places in the document they came from, and these are citations content parts. This considerably different shape appears when the request turns on Claude's citations feature by adding `"citations": {"enabled": True}` to the document dictionary.